A newly hired systems administrator at a Claude Enterprise organization needs to know which of Anthropic's two HIPAA setups is in force, and nobody on the team remembers.

The answer is in the admin settings. Ask an Owner to go to **Organization settings > Data and privacy** at claude.ai/admin-settings/data-privacy-controls and look for a row named **Unified HIPAA configuration** with a check mark. That row confirms the unified configuration, as opposed to the earlier one for Claude Code (local mode) and Cowork (local mode). The **HIPAA configured** label in Claude Desktop can't settle the question, because it looks the same under both.

If the row doesn't show, the organization may still have the unified configuration. In that case, ask the organization's Anthropic account team. An organization without an account team asks Anthropic Support at support.claude.com.